**Restarted the server to pick up a config change, and now every agent and session is gone. Self-hosted Claude Managed Agents, default setup. Where did they go?**

The restart erased them. By default the server has no database, and in that case it holds agents, sessions, and session history in memory only. Any restart wipes that data, whatever the reason for it.

Set up a database, and the server stores agents, sessions, and session history there instead. Sessions and their history then stay in that database until you delete them.